The Service Accounts endpoints of the Claude API sit under the path `/v1/organizations/service_accounts`. There are eight of them, covering create, list, get, update and archive for service accounts, plus add, list and remove for a service account's workspaces. Every one of the eight has the same authentication requirement: the request must carry an OAuth access token with the `org:admin` scope. Admin API keys are not accepted on any of these endpoints.